**Sketching an internal wrapper around the Claude Enterprise Plugins API. How many different URLs do I need for acting on one plugin itself?**

One. The path `/v1/organizations/plugins/{plugin_id}` handles three operations, and the HTTP method decides which one runs:

| Method | Effect | Scope | Python SDK method |
| --- | --- | --- | --- |
| `GET` | Returns the plugin | `read:plugins` | `client.organization.plugins.retrieve(...)` |
| `POST` | Changes the version members are served | `write:plugins` | `client.organization.plugins.update(...)` |
| `DELETE` | Removes the plugin permanently | `write:plugins` | `client.organization.plugins.delete(...)` |

All three need an Enterprise Admin API key. The Plugins API is available only to Claude Enterprise organizations, not to Claude Platform (Claude Console) organizations or to organizations with HIPAA readiness enabled. Despite its name, `update` is not a general edit call: `served_version_id` is the only field it can change.